"Deployment" has a specific meaning in self-hosted Claude Managed Agents: one or more servers, the database they use, and your sandboxes, taken together. It is also the unit for separating trust, as each trust level needs a deployment of its own. The security model for self-hosted sandboxes, which otherwise applies, advises something else, namely a separate workspace and environment per trust boundary. That advice is replaced once you host the service yourself.